**Step 2 of `FlexibleOrchestrator.process()`: the worker call**

Step 2 of `FlexibleOrchestrator.process()`, in the Claude Cookbook's Python orchestrator-workers recipe, builds and sends one prompt per subtask. A worker is the LLM call that carries out one subtask, and its prompt is formatted with the original task, the subtask's type and description, and any extra context.

```python
worker_input = self._format_prompt(
    self.worker_prompt,
    original_task=task,
    task_type=task_info["type"],
    task_description=task_info["description"],
    **context,
)
worker_response = llm_call(worker_input, model=self.model)
worker_content = extract_xml(worker_response, "response")
```

`llm_call` sends the prompt to Claude, and `extract_xml` reads the content of the `response` tag.